**Exercise: separate reply text from tool activity in a Claude Managed Agents stream**

While an agent in Claude Managed Agents (beta) works, the application receives real-time updates as streamed events. This Python SDK function sends one message to an existing session and sorts the events into two lists.

```python
from anthropic import Anthropic

client = Anthropic()

def run_turn(session_id, text):
    reply, tools = [], []
    with client.beta.sessions.events.stream(session_id) as stream:
        client.beta.sessions.events.send(
            session_id,
            events=[
                {
                    "type": "user.message",
                    "content": [{"type": "text", "text": text}],
                },
            ],
        )
        for event in stream:
            match event.type:
                case "agent.message":
                    for block in event.content:
                        if block.type == "text":
                            reply.append(block.text)
                case "agent.tool_use":
                    tools.append(event.name)
                case "session.status_idle":
                    break
    return reply, tools
```

The stream is opened first and the message is sent inside it. The function executes no tools itself. A name such as `write` or `bash` in `tools` reports a call that runs inside the session's sandbox, where file writes, bash commands and other tool calls execute. Web search and web fetch differ in that they run outside the sandbox.

Two sample apps in `anthropics/claude-quickstarts` present the same two kinds of information in a real interface. The research analyst in the Chat SDK quickstart streams its reply into a browser chat, and a live feed shows the tool calls at the same time. The spreadsheet analyst in the assistant-ui quickstart is assembled from assistant-ui primitives, and one reducer, a function that folds a sequence of events into display state, turns the session event log into messages and tool cards.